**Do I have to register my team's skills separately, or will a Claude Managed Agents session pick them up from the GitHub repo it clones?**

Mounting the repository is enough. When a session in Claude Managed Agents (beta) mounts a repo as a `github_repository` resource, it also loads the skills kept in the `.claude/skills` directory at the repository root.

Timing matters, though. Skill discovery runs a single time for each session, and it reads whatever state of the repository was checked out at session start. If the resource's `checkout` field names a branch or commit, the skills come from that checkout. A skill that lands in the repo later is not discovered by the running session. It loads in a later session whose starting checkout contains it.